**Decision guide: does the Catalyst by Zoho plugin match your question?**

A developer who uses Claude Code and builds on Catalyst by Zoho, a full-stack serverless cloud platform, can find the platform's official Claude Code plugin in the Claude plugin marketplace. It is listed under the platform's own name, Catalyst by Zoho. The plugin includes Skills, and its listing states which topics they cover, so a developer can check a question against those topics before installing.

*Is the question about a particular Catalyst service?* According to the listing, the Skills cover all services on the platform.

*Does it involve developer tooling?* Both the SDKs (software development kits) and the CLI (command-line interface) are among the named topics.

*Is it a design question?* Architecture patterns are included in the listed coverage.

*Does it concern cost?* The listing names pricing as one of the subjects.

*Is a migration involved?* Migration guides appear in the list as well.

*Does the work involve managing resources?* The final topic in the listing is "Zoho MCP tool-based resource management," meaning resource management carried out through Zoho MCP (Model Context Protocol) tools.

A yes to any of these six questions means the matter falls within the scope that the marketplace listing claims for the Catalyst by Zoho plugin's Skills.